# Design note: modelling MCP activities from the Claude Compliance API

A tool that displays MCP history from `GET /v1/compliance/activities` should keep three groups of activity types apart.

**Servers in the organization.** `mcp_server_created` and `mcp_server_deleted` mark a server being added or removed, and `mcp_server_updated` marks a configuration change. `mcp_tool_policy_updated` means the permission restriction for one MCP tool was set or cleared.

**The organization's directory listing.** This has its own types: `mcp_directory_server_created` for a draft, `mcp_directory_server_updated`, `mcp_directory_server_published` once an approved listing is published, and `mcp_directory_server_deleted`.

**Enterprise managed authorization (auto-connect).** Three types cover it, each with a caveat.

- `mcp_server_managed_auth_updated` appears when the settings are set, changed or cleared, including when they are supplied while the server is added or edited. Unprefixed fields describe the state afterwards and are null if no settings remain. Fields starting with `previous_` describe the earlier state and are null if there was none, which always holds for a newly added server.
- `mcp_server_managed_auth_issuer_registered` means an administrator asked the server's authorization server to trust an identity issuer. It is recorded whether the request was accepted, refused or not clearly answered, so the display must not label it a success. Most attempts that ended before Claude tried to send the request, such as the administrator declining at the sign-in page, are missing, and rarely an attempt that got further is missing too.
- `mcp_server_managed_auth_token_exchanged` gives the outcome of a user's attempt to obtain an access token. Repeated failures with one cause may appear once until the cause changes. Requests refused before an exchange is attempted are omitted, except the `connector_scope_not_granted` and `identity_assertion_refused` failures under `error_type`.